Seven days is described as common for a cease-and-desist letter, 14 days for a payment demand and 30 days for cure. These are typical response windows rather than fixed rules, because a contract or protocol may itself set the time allowed. The figures are given by the demand-intake skill of the litigation-legal plugin in Anthropic's claude-for-legal repository, which raises them while asking what window suits the claim.